**Per-tool MCP settings are looked up by tool name**

Switching on a single tool such as `search_tickets` in a Claude API request calls for a map rather than a slice. The tool's name is the string key, and the value carries `Enabled`, set with `anthropic.Bool(true)`. In Go this map has the type `map[string]anthropic.BetaMCPToolConfigParam` and is assigned to the `Configs` field of `anthropic.BetaMCPToolsetParam`, part of the beta MCP connector for remote MCP servers.

```go
configs := map[string]anthropic.BetaMCPToolConfigParam{
    "search_tickets": {Enabled: anthropic.Bool(true)},
}
toolset := &anthropic.BetaMCPToolsetParam{MCPServerName: "my-server", Configs: configs}
```